An application that has Claude answer repeated questions about a long manual, with references back to the text, can cache the manual itself. The document is a top-level content block, which Claude prompt caching accepts. The references cannot be cached on their own, because they are sub-content blocks, and the rule for those is to cache the top-level block instead. Citations are the example of a sub-content block here.